# On-Site and Off-Site Consistency Checks Compared

The audit checklist in the seo-ai-visibility skill, from Anthropic's Small Business plugin, looks for agreement in a business's details both on its website and on outside listings.

**On the site.** The per-page checks require the same name, address and phone on every page. They also call for a single H1 heading that fits the topic, H2s and H3s nested by logic rather than looks, alt text that describes each image instead of listing keywords, and money pages (the checklist's term) no more than two clicks from the homepage. The content checks ask whether anything is contradicted elsewhere, and they single out two different phone numbers as common and costly. They also ask whether prices, staff, service areas or the copyright year have gone stale, whether price range, service area, hours and what is included are stated plainly, whether each page answers a real customer question, and whether each real service has its own page. Repetition can also fail: the duplicate content check flags one paragraph reused across ten location pages with only the town changed, and local search depends on location pages being distinct.

**Off the site.** Four sources are examined:

| Source | What the audit looks for |
|---|---|
| Google Business Profile | Claimed, complete, correct hours, right categories |
| Industry directories | Trade-specific listings read by both assistants and search |
| Review platforms | Presence and recency, not just star count |
| Local citations | Name, address and phone matching the site exactly |

**Where the two meet.** Local citations are measured against the website's own details. The checklist states that mismatched details across listings are one of the most common causes of a business being described wrong by search and assistants alike.